# Vaults and the Update a Vault endpoint

In the Claude API's Managed Agents beta, a vault is the place where credentials are stored so that agents can use them during sessions. The API represents a vault as a `BetaManagedAgentsVault` object. A vault also carries two descriptive properties that its owner can edit: a human-readable name and a map of metadata.

Edits go through the Update a Vault endpoint, `POST /v1/vaults/{vault_id}`. The HTTP method is POST, and the single path parameter, `vault_id`, is a string holding the unique identifier of the vault being changed.

The request body has two parameters, and both are optional.

**`display_name`** is a string or null. It supplies the updated human-readable name for the vault. A name has a minimum length of 1 character and a maximum length of 255, so an empty string falls outside the allowed range.

**`metadata`** is a map or null, and it is applied as a patch on top of the metadata that the vault already has. Each key is handled according to what the request says about it:

| In the request | Effect on the vault |
|---|---|
| Key set to a string | The key is upserted: created if absent, updated if present |
| Key set to null | The key is deleted |
| Key omitted | The key is preserved |

Because neither parameter is required, a request can carry only a new name, only a metadata patch, or the two together. For example, the body `{"metadata": {"environment": "production"}}` upserts the `environment` key and keeps every other metadata key on the vault as it was.